A translation bureau finds an outdated glossary rule in the guidance that Claude follows in one Slack channel. Its developer tries splitting the combined text on blank lines to learn who wrote the rule.

The Claude Tag API (beta; Claude Enterprise organizations only) joins every level's `instructions`, broadest first. Accordingly, the source for instructions is a list, unlike the single source of other settings. It names each level that contributes text, broadest first, and it's empty when none does. A stored-values read can name only the channel or workspace itself.

The list gives the order but not where one level's text ends. To locate the rule, the developer reads with `include_inherited=true` to see the contributors, then reads each one's stored values (the default read). Text from the organization's Slack defaults has to be checked in claude.ai.